**Analytics for projects in the new projects experience**

Projects in the new projects experience have their own daily activity object in the Claude API's beta Analytics API. A status of `"active"` or `"archived"` is expressed with `BetaAnalyticsSessionProjectStatus`. Grouping project activity by `"rbac_group_id"` or `"user_id"` is expressed with `BetaAnalyticsSessionProjectGroupBy`. The object carrying each such project's activity data for a given day is `BetaAnalyticsSessionProjectActivity`.